**The "runs" outcome of `auto` in Claude Managed Agents**

"Runs" is one of three outcomes of the `auto` permission policy in Claude Managed Agents, under which the server evaluates each tool call. It applies when the server determines that the call is safe. The call then executes as it would under `always_allow`, the policy that runs tools automatically, without reaching your client. Custom tools are the exception because your application executes them: such a call does reach the client, marked `allow`.